`read_only_repositories` is spelled `readOnlyRepositories` in Java and PHP and `ReadOnlyRepositories` in C# and Go. It holds a Claude Tag Bundle's read-only list, which takes only `owner/repo` entries, each naming one repository on github.com under the GitHub organization `owner`. A wildcard entry isn't allowed there, and neither is a repository on a GitHub Enterprise host. The Claude Tag API is in beta and available to Claude Enterprise organizations only.